**Q: There's a little lock next to one of my connector tools in Claude. Blocked?**

It isn't blocked. On Claude Enterprise plans, the lock icon marks a connector tool that is capped at "Always ask" for a member on a custom role. The cap is the stricter of the organization-wide tool policy and the highest grant among your roles. The tool works, but your personal approval menu offers only "Needs approval" and "Blocked," so you can't choose "Always allow" to skip confirmations. Claude asks before each call, both in chats and in tasks that you start. A tool that is actually blocked looks different: it's grayed out in your connector settings.